Cloud SIEM is the security capability of the Sumo Logic plugin for Claude. It lists and investigates security insights by severity, entity or status, and it can update an insight's status and its assignee. Five tools under the `insights` prefix handle this work, three that retrieve insights and two that update them:

```
insights___getAllInsights
insights___getInsight
insights___getInsights
insights___updateInsightStatus
insights___updateInsightAssignee
```